Checking only exact and near-exact matches leaves a gap in trademark clearance: it misses marks that a competitor chose because the direct mark was taken. To close that gap, Claude is told to name between three and five related word families and put them to the user with a prompt to confirm or extend the list before continuing. This mandatory step, called the adjacent families sweep, appears in `/ip-legal:clearance`, a first-pass trademark skill in Anthropic's claude-for-legal repository.